Claude Platform's Rate Limits API supports two jobs from code. One is reading the rate limits currently in effect, at the organization level and at the workspace level. The other is setting rate limits for workspaces. A limit set on a workspace can't raise the organization's limits, and per-workspace rate limit configuration is not available on Claude Platform on AWS.